**Q: The Git MCP server is read-only, right? I assumed it just lets an agent look at the log.**

That's a mistaken assumption: it can change the repository too. Adding the Git MCP (Model Context Protocol) server to a Claude Agent SDK agent gives it 13 Git-specific tools. With them, the agent can examine commit history, check file changes, create branches and even make commits in a local Git repository.

Asked to explore a repo's history and summarize recent activity, the `claude-opus-5-5` agent in the Claude Cookbook's Python observability example called `mcp__git__git_log`, `mcp__git__git_status` and `mcp__git__git_branch`. That run was about reading history, but the toolset also includes branch creation and commits, which lets the agent act as a participant in your development workflow.